**Ten seconds for hooks after an interruption**

A user sends a new message while Claude Code is in the middle of a turn, and a tool call from that turn finishes after the interruption. Hooks still run for that call, with as much as 10 seconds to complete. The hooks concerned are PostToolUse hooks, and version 2.1.319 changed them to behave this way on November 6, 2026.